**Worked example: a fill-in expense sheet under the xlsx skill**

Suppose a user asks Claude for a new workbook in which a team will enter expenses in cells B2 to B9, with a total in B10, and supplies one fixed number to be used in the sheet. Anthropic's xlsx skill, the spreadsheet instructions in the anthropics/skills repository, directs several choices.

The total comes first. A sum computed in Python and typed into B10 would stay fixed when the entries changed, so the skill calls for a formula, written here with `openpyxl`:

```python
sheet['B10'] = '=SUM(B2:B9)'
```

With this in place, the sheet recalculates when its inputs change.

Before adding more, Claude is to write only 2–3 formulas and confirm that they pull the expected values. Had the range stopped one row short, the recalculation script `recalc.py` would still have passed it. A successful run proves that formulas evaluate, and an off-by-one range or wrong-row reference leaves a clean file with wrong numbers.

The fixed number needs documentation where the reader will see it, either in a cell comment or in an adjacent cell at the table's end. Since this one came from the user, the note says so plainly. When a real source exists, it is cited, as in the skill's sample: `Source: Company 10-K, FY2024, Page 45, Revenue Note, [SEC EDGAR URL]`. Assumptions get the same treatment.

Because other people will fill the workbook in, it also needs a short legend naming which cells to edit and one example row of realistic values showing the expected format. That row belongs only in a workbook Claude creates. Had the user asked for an edit to an existing file, it would never be added.